**Variables available to a monitor's `command` in Claude Code**

The `command` field of a Claude Code plugin monitor, a background shell command that sends Claude notifications, gets the plugin path variables such as `${CLAUDE_PLUGIN_ROOT}` and `${ENV_VAR}` values from the environment. It never gets `${user_config.*}`, the values users supply for the plugin's `userConfig` options. A monitor that references one doesn't start. Monitor processes also don't receive `CLAUDE_PLUGIN_OPTION_<KEY>` variables.